Suppose a university's course-catalog search service already has an identity from SPIRE, and a public endpoint already publishes the keys that sign it. The developer now wants the shortest list of steps that gets this service recognized by the Claude API.

Workload Identity Federation (WIF) takes three. First, register the OIDC discovery URL with Anthropic as a federation issuer, so Anthropic knows where the signing keys are. Second, write a federation rule that matches the service's SPIFFE ID, the `spiffe://<trust-domain>/<path>` URI that SPIRE assigned it. Third, have the service present its JWT-SVID, the signed token that carries that ID, to Anthropic's token-exchange endpoint.

The endpoint in the first step is normally SPIRE's OIDC Discovery Provider. The developer also needs permission in the Claude Console to create service accounts, federation issuers and federation rules.